**Q: I'm thinking about buying a newly built flat in France. Is there a Claude plugin that can help me look?**

Yes, the Claude marketplace lists one called M2Immo. It is made for searching and comparing new-build homes and land in France, and the properties it covers come from M2's partner developers. With M2Immo you can filter the listings, compare them, check availability and request a callback. The scope matters for your search: the listing describes new-build homes and land only, so a newly built flat fits, and the results are drawn from those partner developers. The marketplace page for the plugin, at claude.com/marketplace/plugins/m2immoneuf, has an "Add to Claude" link.